`customId`, with a lowercase d, is the wrong key for identifying a Message Batch request in the Claude API PHP SDK. The SDK sends that key exactly as written, which leaves the request without a `custom_id`, the field that labels it. Write `customID` or `custom_id` in each entry passed to `$client->messages->batches->create()`.

```php
['customId' => 'req-1', 'params' => [...]] // wrong: no custom_id is sent
['customID' => 'req-1', 'params' => [...]] // right
```